# How to install and run the Receipts plugin for Claude Code

Receipts is a plugin in Anthropic's `claude-plugins-official` marketplace. It turns your own Claude Code session transcripts into a personal impact report, called "receipts", for the conversation where someone asks what all this Claude Code usage is actually buying.

**Step 1. Install the plugin.**

```
/plugin install receipts@claude-plugins-official
```

**Step 2. Choose a time window or a project.** With no argument, the command looks back 30 days. The words `week` and `quarter` select 7 and 90 days, a bare number selects that many days, and `for` followed by a project name limits the report to that one project.

```
/receipts            # last 30 days (default)
/receipts week       # last 7 days
/receipts quarter    # last 90 days
/receipts 14         # last 14 days
/receipts for myrepo # scope to one project
```

**Step 3. Wait a few seconds.** The plugin's README puts the run time at about 1 second for a week of history and 5 seconds for a year.

**Step 4. Collect the two files from your home directory.** One is a markdown report, suited to pasting into a doc or a review. The other is a self-contained HTML receipt that you can open or attach. The HTML receipt carries an **Export CSV** button and prints to a clean PDF. Receipts does not publish anything anywhere.